Swapping the agent on a scheduled deployment in Claude Managed Agents (beta) can return a 400 error when async tools are on and one of the new agent's models doesn't support them. The same rejection occurs when you first enable async tools for an agent with such a model. Both errors come from a model check that the Deployments API performs on requests that enable `async_tools` or that change the agent while it is enabled.